**Q: We already handled certificate trust for git on our Claude Code runners, and now they're going behind a self-hosted Agent Proxy. Is there more certificate work?**

Yes. Behind a self-hosted Agent Proxy, a Claude Code self-hosted runner also needs to trust the proxy's certificate authorities (CAs).

Treat that as its own item next to the setup for Anthropic-managed git, the mode where Anthropic serves a session's clones, fetches and pushes. In that setup, git trusts a private CA through the runner host's system certificate store or through `GIT_SSL_CAINFO`, whose special handling requires Claude Code v2.1.283 or later. When you add the Agent Proxy, confirm that the runner trusts the proxy's CAs too. Self-hosted environments are in public beta on Team and Enterprise plans.